`source`, `name` and `owner` are three descriptive fields of the `plugin_marketplace` object in the Claude Enterprise Plugins API. `source` takes one of four values: `manual`, `github`, `gitlab` or `public_git`. `name` stays fixed for as long as the marketplace exists. `owner` uses the same shape as the owner of a plugin. An organization's GitHub-backed marketplace could show these values, among its other fields:

```json
{
  "name": "engineering-tools",
  "owner": { "type": "organization" },
  "source": "github"
}
```